`state.set`, `turn.step`, `tool.run` and `!ui.resolve` are the first four hooks of the `sec-default` copy built into Claude Code, the security mod for organizations. They read as absent until the engine has a use for them. That use comes while the engine reports that a mod the organization requires has stopped running: the four hooks then refuse new work with one message, until that mod runs again or is no longer required. On a person's own machine the copy hears no such report.